**Zoom Scribe fast mode behind a proxy**

Fast mode is one of Zoom Scribe's modes, alongside batch mode. The Zoom docs show JSON examples for it, but the Scribe samples validation in the Zoom plugin for Claude notes that fast mode can be proxied as multipart upload handling on your own server, as the official zoom/scribe-quickstart confirms. The same reference says `multer` memory storage is enough for a small fast-mode demo.